**Maybe I misconfigured something. We offer Enterprise Frontier Safeguards on Claude Platform, and none of our customers' Sealed Safety Data ever shows up in Access Transparency. Which setting turns that on?**

You didn't misconfigure anything. Claude Platform currently produces no Access Transparency record for safety data held in a bucket, and Sealed Safety Data for Enterprise Frontier Safeguards (EFS) customers falls under that rule. An empty result for that data is the expected state on Claude Platform today. The Access Transparency records that do exist are delivered to your organization's Compliance API Activity Feed rather than to your customers, so if a customer asks about records for their Sealed Safety Data, tell them that none currently exists on Claude Platform.